**Reversible planning and machine verification**

Reversible planning and machine verification are two properties of plan-validate-execute, the Agent Skills workflow in which Claude writes a structured plan file, a script validates it, and Claude then executes it. Planning is reversible because Claude can iterate on the plan file while the original files remain untouched. The plan is machine-verifiable because a script provides objective verification, and validation happens before any change is applied.